Halfway through a long session with a hotel's booking agent, the front-desk software learns that the pool is closed for the week. Ahmed, the developer, has been pasting such notices into the guest's own chat text, which mixes the hotel's instructions with the guest's words.

A system message event in Managed Agents (beta) on the Claude API suits this better. Sent through `POST /v1/sessions/{session_id}/events`, it supplies privileged context for the turn it accompanies and for all subsequent turns. It is appended to the session's system context as a `role: "system"` turn, and it does not replace the top-level system prompt, so the hotel's original instructions remain.

Support is limited to models that accept mid-conversation system messages. Each request allows at most one, placed as the final event directly after the `user.message`, `user.tool_result` or `user.custom_tool_result` that it accompanies.